A newsroom's fact-checking system splits each article among several cooperating agents. The developer builds a cost breakdown, adds up what each worker spent, and finds the sum differs from the total reported for the whole job.

On Claude Managed Agents (beta), those workers are threads within one session. Retrieving a thread returns its own `usage` object with `list_cost` (consumption priced at public list rates) and `active_seconds` (running time), priced for that thread. Two things keep the thread figures from adding up exactly to the session's `list_cost`. Each thread's figure is rounded independently, and thread figures leave out the session's running-time cost.

The per-thread numbers suit the breakdown of which worker spent what. For judging how close the article's job is to its session budget, the hard spend cap, read the session's `list_cost`, since the budget is enforced against that figure.